**Chat replies with less structure than the content needs**

If Claude Fable 5.1 answers in unbroken prose where a list or header would help, check the prompt for rules that discourage formatting. Such rules were written for earlier models, which leaned too heavily on bullets and bold. Claude Fable 5.1 tends the other way, producing less bold and fewer headers, lists and quotation marks. A better rule allows lists on request or for multifaceted content, drops bullets, headers, lists and bold when the person explicitly wants minimal formatting, and keeps conversational, personal or emotional exchanges in plain prose. The fix is to delete or replace the prompt's anti-formatting language.